A nightly job at a translation-subtitle studio fetches whatever its Claude agent produced, and it crashes partway with HTTP 400 on certain files while others arrive intact.

Not every file listed for a Claude Managed Agents session (one run of an agent) can be downloaded. Each listed file has a `Downloadable` field, and a download attempt fails with a 400 when it is false, so those entries must be skipped. In the Anthropic Go SDK the session-scoped listing uses the beta `client.Beta.Files`, while the download goes through `client.Files`:

```go
files := client.Beta.Files.ListAutoPaging(ctx, anthropic.BetaFileListParams{
    ScopeID: anthropic.String(session.ID),
    Betas:   []anthropic.AnthropicBeta{anthropic.AnthropicBetaManagedAgents2026_04_01},
})
for files.Next() {
    f := files.Current()
    if !f.Downloadable {
        continue
    }
    resp, err := client.Files.Download(ctx, f.ID, anthropic.FileDownloadParams{})
    if err != nil {
        panic(err)
    }
    data, err := io.ReadAll(resp.Body)
    resp.Body.Close()
    if err != nil {
        panic(err)
    }
    fmt.Println(f.ID, len(data))
}
if err := files.Err(); err != nil {
    panic(err)
}
```

The bytes come from `resp.Body`, read with `io.ReadAll` and then closed.